During a code review, security engineer Dmitri Volkov notices that a teammate's Model Context Protocol (MCP) server answers any incoming HTTP connection without checking where it came from. He worries that a malicious web page could talk to it.

MCP's Streamable HTTP transport addresses this with a mandatory check. Servers MUST validate the `Origin` header on all incoming connections, and the purpose is to prevent DNS rebinding attacks. When the `Origin` header is present and invalid, the server MUST respond with HTTP 403 Forbidden:

```
HTTP/1.1 403 Forbidden
```

A body is optional in that response. The server MAY include a JSON-RPC error response that has no `id`. Dmitri asks his teammate to run the check on every connection and to return 403 in the case where the header is present but invalid.